**Q: I measure my documents in characters, not tokens. Roughly how much text fills the context window on Claude Haiku 5.5?**

About 2.5M Unicode characters, or roughly 555k words. That estimate is for the 1M-token context window on the current tokenizer, and it holds equally for Claude Fable 5.2, Claude Opus 5.6 and Claude Sonnet 5.6, which have the same window size as Claude Haiku 5.5.

You may come across a figure of about 750k words per 1M tokens. It describes models from before the current tokenizer, which was introduced with Claude Opus 4.7. Sizing inputs for the latest models with that older number overestimates how much text fits.